# Annotated skeleton: a custom hillclimb page in HTML and JavaScript

Below is a minimal page of the kind a script generates when a `claude-api` skill user asks for a view that the builder's `report.html` does not provide. The values are illustrative.

```html
<meta http-equiv="Content-Security-Policy"
      content="default-src 'none'; script-src 'unsafe-inline'; style-src 'unsafe-inline'; img-src data:">

<h1>Flow: ticket-triage</h1>
<p>40 cases x 3 reps. Built at 14:05.</p>
<p>This page lists each round's change beside its score.</p>
<p>Score: share of tickets routed correctly. Higher is better.</p>
<pre id="out"></pre>

<script>
const data = {"answer": "\u003c/script>\u003cb>done"};
document.getElementById("out").textContent = data.answer;
</script>
```

**The meta tag.** This policy string is used exactly as written. It prevents anything embedded in the page from loading anything over the network. Because `img-src` permits only `data:`, images are inlined as `data:` URIs.

**The opening block.** The top of the page says what it is. It names the flow, cases x reps (reps being repeated attempts at a case), grader and model, limited to those that exist so far, and adds the build time and one plain sentence on what the page shows. A real results page would list its grader and model here too. Any score comes with what it measures and which way is better.

**The data block.** The sample answer holds a closing script tag, the kind of text model output can contain. The generator writes every `<` in embedded JSON as `\u003c`, so none appears literally inside the block. The value reaches the screen through `textContent`, which displays the characters as text. Assigning it with `innerHTML` is never acceptable.